The provision-sandbox-access skill is one of six skills in the Ngrok Agent Skills plugin listed in the Claude marketplace. It gives every sandbox, container, device or tenant its own isolated ngrok endpoint. These endpoints are provisioned programmatically at runtime from a control plane, and the skill covers the set of resources that each workload needs, including a service user.